Official Model Context Protocol (MCP) SDKs implement transport changes, so a change to a transport can affect them. When it does, the change is expected to be coordinated with the SDK Working Group and to come with clear guidance on how to implement it. Meeting both expectations is one of the criteria by which the MCP Transports Working Group defines its success.